Claude model availability on Google Cloud's Agent Platform (formerly Vertex AI) varies by region. For a Claude Desktop on 3P deployment, the region that matters is the one given in the `inferenceVertexRegion` configuration key, and every Claude model the organization plans to deploy must be turned on there. Administrators do this one model at a time, finding the model and clicking **Enable** in Model Garden.